**One page or several: sizing a workspace rate-limit listing**

Getting all of a workspace's matching rate-limit entries from the Claude API in one response takes no extra parameter. With no page size given, List Workspace Rate Limits puts all remaining entries on one page and sets `next_page`, the cursor for further results, to `null`. To cap how many items a page may hold, choose a number between `1` and `1000` inclusive and send it as the `limit` query parameter.

```
GET /v1/organizations/workspaces/{workspace_id}/rate_limits?limit=20
```